**Tool results cleared without notice on Claude Sonnet 5.6**

An agent that saved important tool results only after being warned that they were about to be removed needs rechecking on Claude Sonnet 5.6, because that model isn't warned. The advance warning goes to Claude Sonnet 5.5 but not to the newer model. The feature doing the removal is context editing, which is in beta and can clear older tool results out of a conversation. Test your Claude Sonnet 5.6 agent to confirm that anything it will need later gets stored in time.